**Q: I'm new to Claude Code's sandbox, and a command Claude ran can't connect to a server. Where do I even start looking?**

Start with two checks. With Bash sandboxing on, Claude's shell commands can reach only certain hosts, meaning websites or servers.

1. **Was the host allowed?** If not, add it to the `sandbox.network.allowedDomains` list. `CONNECT tunnel failed, response 403` and `Connection blocked by network allowlist` are the errors that call for this fix.
2. **Does the program use the sandbox network proxy?** Plain `ssh`, `dig`, and most database drivers ignore it, so their connections fail even to allowed hosts, with errors such as `Network is unreachable` or `Could not resolve host`. Those programs need to run unsandboxed, with your own access to files and hosts.

Press `Ctrl+O` to read the error in the transcript viewer.